Three times a month, an architecture firm's agent on the Claude API is asked to draft a site-visit report, which follows four pages of house rules on headings, photo captions and terminology. On all other days those rules are dead weight, but the developer keeps them in the system prompt for lack of a better place.

Skills are the better place. They hold task-specific instructions that Claude should load only when relevant. Each skill is a folder containing a file named `SKILL.md`, so the report rules go into a layout like this:

```
site-visit-report/
  SKILL.md
```

By default, the skill's description sits in Claude's context, and Claude reads the full file when the task calls for it. A question about meeting times leaves the four pages unread, while a request for a site-visit report leads Claude to open them.